**Decision guide: zero, one or several systems report an account**

In Step 4 of the estate-and-tax-brief skill, part of Anthropic's Claude for Financial Advisors plugin, Claude collects each account's titling (its registration) and beneficiary. The custodian, the portfolio platform and the alts platform can each report on the same account. What the skill tells Claude to do depends on what came back.

**The custodian is unavailable or silent on beneficiaries.** If no custodian connector is live, or the custodian doesn't report an account's beneficiaries, Claude takes the titling and beneficiaries from the portfolio or alts platform, the estate platform's balance sheet, or the advisor. Every value is attributed to whichever of them returned it. A stand-in is reported as that platform's own value, never as the custodian's record.

**Nothing came back at all.** The skill's Connector Placeholder Convention, its rule for unavailable data, turns on the data and not on the list of systems. A pending marker appears only when no system returned the value and the advisor has not supplied it. Claude then says where the data would come from, offers the manual fallback of pasting or uploading the account list or titling, and continues without waiting. That account's rows in the comparison table read "— pending [custodian]".

**Only one system reported.** Its name goes beside the value in the **Actual titling / beneficiary** cell, and the value is not presented as confirmed.

**Two systems agree.** This counts as a cross-check. One system standing in for another does not.

**Two systems disagree.** A contradiction about what is on file today is a material conflict. Claude stops and puts it to the advisor as a blocking question. Choosing one value silently and footnoting the discrepancy are both ruled out.